Santiago manages access for a university's Claude Enterprise organization. He wants only a few trained staff to build packaged workflows for Claude, so he opens each group's settings looking for a switch and finds none.

He is looking at the wrong level. Whether members can create and use skills (folders of instructions, scripts, and resources that Claude loads for a task) is an organization-wide setting. It is one of a handful of settings that sit above groups and don't attach to any single one. Finer control comes from custom roles. A custom role's Create skills capability decides who can build skills, and the role's sharing capabilities decide who can share them. Santiago can turn skills on for the organization and then use custom roles so that only the trained staff can build.